**After a reorg, how do I find stale members in Claude Enterprise groups?**

*People moved teams, and I suspect some kept access through old groups.*

Run an audit with the Admin API. Start by listing your organization's groups and recording three fields for each: `id`, `name`, and `role_ids`. The `role_ids` show which groups carry roles you consider sensitive. For each of those groups, page through the full membership:

```http
GET /v1/organizations/rbac_groups/{rbac_group_id}/members
```

Compare the member emails against your identity provider's roster to spot anyone who no longer belongs. These group reads need an Enterprise Admin API key with the `read:rbac_groups` scope, and a key with the read-only `read:org_audit` scope can call them too. Group endpoints exist only for Claude Enterprise organizations, not Claude Console ones.